A greenhouse-monitoring script in Python asks Claude for a daily summary, and its owner wants the log to distinguish "we stopped waiting", "we never connected", and "the API said no". The Claude Python SDK has a class for each:

```python
try:
    summarize_sensors()  # calls the Claude API
except anthropic.APITimeoutError:
    log("client timeout")
except anthropic.APIConnectionError:
    log("no response arrived")
except anthropic.APIStatusError as e:
    if e.status_code == 402:
        log("billing problem")
    else:
        log("error response")
```

`APITimeoutError` means the SDK stopped waiting. `APIConnectionError` covers every connection failure before a response arrives, including that client timeout, so the timeout clause comes first. `APIStatusError` catches every error response and also an error event in a stream. A status without its own class, such as 402, is found by comparing `status_code`.